For questions about an accounting firm's clients, Claude has tools named `client_list`, `client_access`, `client_managers`, `client_users`, `get_client_activity` and `get_client_stats`. Other tools concerning the practice and its accounts are `organisations`, `practice_users`, `colleague_time_spent`, `check_account_config`, `list_checks`, `list_flows` and `list_insights`, and there is also `submit_feedback`. All of them come from the Dext connector, whose marketplace listing describes every tool as read-only.